# Design note: Inspector Core across three quarters

Inspector V2, the redesigned Model Context Protocol (MCP) inspector, is organized around Inspector Core. Core is a shared-code layer that exposes common MCP and protocol interfaces to each front-end, with the aim of maximizing code reuse among the Web, CLI and TUI (terminal UI) implementations. The Inspector V2 Working Group's charter gives Core a milestone in each of three quarters.

**Design first.** The architecture of Inspector Core is to be finalized by the end of Q1.

**Integration second.** Two end-of-Q2 criteria test Core against its consumers on the `v2/main` branch of `modelcontextprotocol/inspector`. One requires that Core be merged to `v2/main` and function end-to-end with the Web UI. The other requires that the CLI Inspector and the TUI Inspector be merged to the same branch and function end-to-end with Core. In both cases a merge alone does not meet the criterion, because each one also asks for working end-to-end behavior.

**SDK adoption last.** By the end of Q3, Core is meant to run on MCP TypeScript SDK V2. This target carries a condition that the earlier ones do not: it is gated by the delivery schedule of the TypeScript SDK Working Group. Inspector Core consumes the TypeScript SDK, but maintaining MCP SDKs in any language is outside the Inspector group's scope, so adopting SDK V2 requires coordination between the two groups. The charter lists the adoption work item as blocked, gated by the TypeScript SDK group, with Bob Dickinson as its owner.